The Message Batches API, Anthropic's service for processing large groups of queries asynchronously, launched on October 8, 2024 in public beta on the Anthropic API. At that launch it supported three models: Claude 3.5 Sonnet, Claude 3 Opus and Claude 3 Haiku. Anthropic pointed developers who wanted to begin using the beta to its documentation and pricing page.